# Troubleshooting: The Eval Runner Refuses to Start a Hill-Climb Round

**Symptom.** During a `/claude-api hillclimb` session, the loop that iteratively improves a Claude app against a fixed eval, a round stops because the runner will not launch.

**Likely cause.** A harness file has changed. The harness paths are the runner script, the grader, and any other file that the eval command executes. The user names them during setup, and they are stored as repo-relative paths under `harness_paths` in `_state.json`, the loop's state file. If any listed file differs from its state when the user last ran the runner with `--approve-harness`, the runner declines to start.

**Why it works this way.** An unreviewed edit to a grader or runner script would otherwise turn the eval into a different eval without anyone noticing. The gate converts that edit into a visible stopped round.

**Fix.** Review the change to the listed file. Once it is accepted, the user runs the runner with `--approve-harness` again.

**When to expect it.** The agent loop or harness code is one of the levers a user can put in scope, alongside the system prompt, skill or instruction files, tool descriptions, and model or API parameters. If an in-scope edit lands in a file that is also a listed harness path, the next round stops until it is approved.

**What the gate does not do.** It notices changes only in the files it digests, so an edit to an unlisted file passes unseen. The actual boundary is the session allowlist for the runner command.